`Couldn't reach` and `didn't answer, or it has no branches yet` are messages from Claude Code's `/ship` command on GitLab, Bitbucket, or Azure DevOps. One cause is a host that redirects your remote's address. Check for that in your shell:

```bash
git ls-remote <remote>
```

If the output shows `warning: redirecting to` and an address, run `git remote set-url <remote>` with that address, then run `/ship` again. With no such warning, follow any steps in the message, or push the branch yourself.